**Two versions of the same tokens, one held and one clean**

To block a resend after a crash and still be able to undo the block, Anthropic's Python sample for refreshing Linked billing customer tokens keeps two objects in memory. One is what it loaded from the secret store. The other is a copy flagged as on hold with the reason `"lost"`, written to the store before anything is sent to `auth.claude.com`. A mid-refresh stop leaves the flagged copy stored; writing the first object again removes the hold. Claude Platform OAuth is in beta. The copy comes from `replace`, imported from `dataclasses`:

```python
from dataclasses import replace

held = replace(tokens, on_hold=True, hold_reason="lost")
save_tokens(connection_id, held)
```